The non-beta types of the Claude SDKs distinguish the Skill resource, `Skill`, from the container's Skill reference, `ContainerSkill`. The beta types adopted the same split in releases that stopped sending `skills-2025-10-02`, such as TypeScript SDK 0.122.0 and Python SDK 1.2.0. The resource took over the name `BetaSkill`. The reference in the beta Messages types, which used to hold that name and still carries `type`, `skill_id`, and `version`, was renamed `BetaContainerSkill`.